**Developer exports `ANTHROPIC_API_KEY` on a managed machine. Does Claude Code still send telemetry to our collector?**

It depends on which managed setting names your organization on that computer.

- With your organization in `allowedAdminConsoleOrgUUIDs`, the session sends to the OpenTelemetry collector set in the Enterprise Admin Console.
- With `forceLoginOrgUUID`, the session doesn't start at all.

The same holds for a session that uses `ANTHROPIC_AUTH_TOKEN` or `apiKeyHelper`. Because such a session doesn't use your organization's connection, it has no inference token to reuse, and a collector that requires a token refuses its data unless an **OTLP headers helper script** supplies a credential. On a computer with no managed settings, a session using an Anthropic API key sends your collector nothing.